Text-to-SQL with Claude is a guide in Anthropic's claude-cookbooks GitHub repository, kept in the `capabilities/text_to_sql` folder. It teaches how to generate complex SQL queries from natural language, which is the task that the term text-to-SQL names. Three approaches are covered: prompting techniques, self-improvement, and retrieval-augmented generation (RAG). The `capabilities` directory that holds it collects guides that each explore one capability of Claude, alongside guides on classification and RAG.